Reading her access logs, a library systems administrator notices that a large share of the requests to the catalog's MCP server come from a handful of address ranges. She suspects one aggressive bot.

Those ranges may simply be claude.ai. According to the abuse-protection reference in the `build-mcp-app` skill of Anthropic's `mcp-server-dev` plugin, traffic from claude.ai to an MCP server is proxied through Anthropic's egress, so every claude.ai web user arrives from the same small set of IPs:

```
160.79.104.0/21
153.61.216.0/21
2607:6bc0::/48
```

The reference points to https://platform.claude.com/docs/en/api/ip-addresses for these ranges. If her heavy traffic falls inside them, it can come from many separate web users who share the same egress addresses. Blocking it as a single abuser would cut off those claude.ai users together.